Resumable Messages can be used by an organization under zero data retention (ZDR), since this Messages API beta on select models is ZDR-eligible. When a turn pauses, the developer keeps the resumption token that continues it, so the pause adds no retention. Eligibility has boundaries. Whatever data retention requirements the chosen model has still apply, and message threads and Message Batches are not eligible for ZDR.